**Briefing: how open is the MCP ecosystem?**

**Subject.** The Model Context Protocol (MCP) is an open standard for connecting large language models to external systems. It was created at Anthropic and open-sourced in November 2024. Applications offer their tools and data to AI assistants through MCP servers.

**Not limited to Claude.** MCP is an open-source protocol and does not work only with Claude. In an article dated October 31, 2025, Anthropic says that Claude pioneered adoption of MCP and that other AI providers have now adopted the same protocol. The result, in Anthropic's account, is that anyone can connect to the same ecosystem of MCP servers.

**Servers inside Claude.** Within Claude, MCP servers that users can connect to are called Connectors. Anthropic's examples span several kinds of work. Design assistance comes from Canva and Figma, issue tracking from Linear and error tracking from Sentry. Stripe supplies payment data, Hubspot automates CRM tasks and Notion covers workspace documentation. The article notes that there are many more.

**Servers outside Claude.** Beyond Claude's own list, an ecosystem of MCP servers can be found on the open-source MCP Registry.

**Who can build.** Open-source status means that anyone can adopt MCP to link AI with applications. Builders can turn to the Model Context Protocol documentation, which walks through building with MCP, and to the Model Context Protocol quickstart, whose working examples can be modified for their own needs.